# How to follow membership changes on a Claude Design project with the Compliance API

Individual access to a Claude Design project shows up in the Compliance API activity feed as three activity types. Request them with the `activity_types[]` filter, and keep paging until `has_more` is `false`:

```
GET /v1/compliance/activities?activity_types[]=design_project_member_added&activity_types[]=design_project_member_role_updated&activity_types[]=design_project_member_removed
```

**1. Identify the kind of member.** All three activities carry `principal_type`. The value "account" means a user, "compartment" means a named access group, and "trusted_service" means an authorized agent.

**2. Interpret the identifier.** On `design_project_member_added`, the meaning of `principal_id` follows from that type: a tagged user ID such as "user_01HX..." for an account, the group's identifier for a compartment, and the service's identifier for a trusted service.

**3. Read the grant.** `design_project_member_added` (`DesignProjectMemberAdded`) says that a member received access to the project in `design_project_id`. Its `role` is "viewer", "commenter", or "editor". A compartment member is always view-only.

**4. Apply role changes.** `design_project_member_role_updated` (`DesignProjectMemberRoleUpdated`) puts the new role in `role`, using the same three values, and the earlier role in the optional `previous_role`.

This Python function turns one parsed activity from the response's `data` array into a line of text:

```python
def describe(a):
    who = f'{a["principal_type"]} {a["principal_id"]}'
    project = a["design_project_id"]
    kind = a.get("type")
    if kind == "design_project_member_added":
        return f'{who} joined {project} as {a["role"]}'
    if kind == "design_project_member_role_updated":
        before = a.get("previous_role") or "unknown"
        return f'{who}: {before} -> {a["role"]} on {project}'
    if kind == "design_project_member_removed":
        return f'{who} lost access to {project}'
```

The function falls back to "unknown" because `previous_role` can be missing or null.